# How to add a channel manager in Claude Tag

A channel manager sets up Claude Tag (Claude in Slack) for a specific channel without being an Owner. The feature is available on the Enterprise plan. An Owner can add managers, and so can a Claude Tag admin whose role also sets **Identity & Access** to **Can manage**.

1. **Open the channel's page.** Go to **Claude's access > Channels** and select the channel, which has to be a public or private channel. When it's missing from the list, add Claude to it in Slack and come back.
2. **Select Add managers.** The control is in the page header. Search for people or groups and select each one. Individuals go into the channel's default group. Groups come from `claude.ai/admin-settings/groups`, and one group can manage several channels.
3. **Check access levels.** Naming a channel's first manager creates a custom role called **Channel managers** followed by the channel's name and ID, holding the **Claude Tag channel setup** permission. It takes effect only for members on the **Custom roles** access level.

What step 3 requires depends on whom you picked:

- A member on the User or Claude Code user level moves to **Custom roles** as part of being added. You confirm first if they already hold other custom roles. The move doesn't happen when an identity provider manages levels, or when a Claude Tag admin lacks **User Management** set to **Can manage**.
- A member on any other level shows **Not in effect** until you change the level on the Members page.
- Adding a group leaves every member's level as it was.
- Owners appear as **Already has full access** and can't be added, since they can configure every channel already.

Tell the new managers that you added them.